The owner of a small machine shop has no sensors on his older mills and has never linked his maintenance software to anything. He assumes that help with finding faults is out of reach until he does.

The breakdown-diagnosis skill in Claude for Manufacturing requires no connector. Its compatibility note says that it runs usefully with no sensor data and no connector, so he can start now.

When a connection exists, the skill reads a CMMS (computerized maintenance management system) connector for assets, maintenance history and PM (preventive maintenance) plans. Limble, added through custom-connector, is the worked example of such a connector. The skill also reads historian sensor exports, photos and manuals from Microsoft 365. With or without those links, its output is a draft that the technician applies.